**Briefing: the StackHawk HawkScan plugin for Claude Code**

StackHawk HawkScan is a plugin in the Claude marketplace, with its listing at claude.com/marketplace/plugins/stackhawk-hawkscan. It brings HawkScan scanning into Claude Code. HawkScan produces DAST results, where DAST stands for dynamic application security testing, the practice of testing an application for security problems while it runs.

The marketplace listing sums up the plugin's purpose in one sentence: "Configure, run, and interpret HawkScan DAST results inside Claude Code." The three verbs in that sentence correspond to the three capabilities that the listing goes on to name.

*Configure.* The plugin generates configuration files named `stackhawk.yml`.

*Run.* The plugin runs HawkScan scans, and it can do so in two ways. One is the CLI, meaning the command-line interface, and the other is Docker.

*Interpret.* The plugin takes the security findings from a scan and, in the listing's words, transforms them "into prioritized fix tasks for your coding agent." The findings therefore end up as tasks with an assigned priority, addressed to the coding agent that the developer uses.

All three activities take place inside Claude Code, according to the listing, which also carries a link for viewing the plugin's source.